The `tools` list and the `disallowedTools` field of a Claude Code subagent definition can each block that subagent from spawning others. Subagents spawn further subagents with the Agent tool, and by default they are allowed to. Leave `Agent` out of the subagent's `tools` list, or add `Agent` to its `disallowedTools`, and the subagent can't start other subagents with that tool. A read-only reviewer is a typical candidate for this restriction.